Four removal paths in Claude Enterprise leave no per-plugin entry on the Compliance API Activity Feed: a Git synchronization, deleting the plugin's marketplace, deleting a member's account, and deleting the organization. Asking the Plugins API what was removed does not help either, because it has no deletion report; the only sign is absence from the following list response. Periodically comparing a full listing with the previous one catches these cases. Only an individual deletion, done by API call or in claude.ai, produces the event `claude_plugin_deleted`.